**Q: I keep seeing a "Design" folder in Anthropic's knowledge-work-plugins repo. What is it, and is it only for Cowork?**

That folder holds the Design plugin, a design productivity plugin in the anthropics/knowledge-work-plugins repository on GitHub. It isn't limited to Cowork. The plugin is primarily designed for Cowork, Anthropic's agentic desktop application, but it also works in Claude Code.

It helps with six areas of design work: design critique, design system management, UX writing, accessibility, research synthesis and developer handoff. According to its README, it works with any design team. You can use it standalone, supplying the input yourself, or connect Figma and other tools, which the README describes as making it "supercharged".